Whole S3 buckets, folders and individual documents are all valid locations when pointing an Amazon Bedrock knowledge base at Amazon S3. The bucket that receives the uploads needs to exist beforehand, while the timing of the uploads is flexible, since files may be added once the knowledge base already exists. Anthropic gives this guidance in the setup instructions for its Claude Customer Support Agent quickstart.